Lena is writing a Claude Code mod in which a project lead enters a checklist, one task per line. She expects her callback to get an array of lines and starts looping over it, only to find it holds characters. For a multi-line `Input` (a mod text field with `rows` of 2 or more), both `onSubmit` and `onInput` are handed the complete text as one piece, with `\n` joining the lines. To get a list, she splits it herself:

```javascript
let tasks = []

Input({
  key: 'note',
  label: 'Note',
  placeholder: 'Write a note',
  rows: 4,
  onSubmit: (text) => {
    tasks = text.split('\n')
  },
})
```

The multi-line field needs Claude Code v2.1.301 or later and is drawn in the terminal and the Desktop app. Earlier versions and the VS Code extension give a one-line field.